**Q: My instinct is to lock down an agent's overall workflow but let it make its own calls on the details. Does that match what Outtake found?**

Yes, that is the Outtake team's recommendation. In Anthropic's July 22, 2026 article on the Recon Agent, their cyber investigator built on Claude, they advise hardcoding guardrails at the orchestration layer while keeping those constraints from reaching into low-level judgment calls. In their view, the improvisation space is where the best results come from. The principle took shape while the team was prototyping in Claude Code: constrain the agent tightly with orchestration rules of the form "always do X, Y, Z when investigating a domain," and leave it free to improvise whenever judgment is required.